An Opus advisor for a Fable or Mythos executor is possible only at version 5. Claude Fable 5 and Claude Mythos 5, when running the task as executor, accept Opus 5, Opus 5.5 and Opus 5.6 as the guiding model, while the 5.1 and 5.2 versions accept no Opus model. Their full list in the beta advisor tool of the Claude API has nine entries: those three Opus models plus Mythos and Fable 5.2, 5.1 and 5. Executors Claude Opus 5, Opus 5.5 and Opus 5.6 use that identical list.